A new hire inherits a Model Context Protocol (MCP) server and finds that one slow operation appears as three tools with nearly identical names. SEP-1686, the tasks proposal created on 2025-10-20, described this workaround, using a `long_running_tool` as its example:

```
start_long_running_tool
get_long_running_tool_status(token)
get_long_running_tool_result(token)
```

The first starts the work and returns a tracking token of some kind, such as a job ID. The second accepts that token and returns the current status. The third accepts the token and returns the result if it is available.

The split let servers offer deferred retrieval before tasks existed, with compromises such as depending on the agent to poll. Tasks instead provide a task ID for querying state and results. They shipped as experimental in the `2025-11-25` specification, and the draft specification moves them to the `io.modelcontextprotocol/tasks` extension.